Hannah administers logins for a university's research tools. A lab wants to test its remote Model Context Protocol (MCP) server, and she asks how the testing tool will tell the authorization server which application it is. She has already issued the lab a client ID and secret.

The MCP Inspector identifies itself during its OAuth flow through whichever of four mechanisms is configured:

- dynamic client registration
- a pre-registered static client, given with `--client-id` and `--client-secret`
- a Client ID Metadata Document, given with `--client-metadata-url`
- an enterprise-managed identity provider (IdP)

Since Hannah has created the credentials in advance, the static client matches her setup, and the lab passes them with `--client-id` and `--client-secret`. A team that publishes a Client ID Metadata Document would supply its address with `--client-metadata-url` instead. This step comes after metadata discovery and before the browser sign-in.